**21.4 seconds versus 4.9 seconds: what made the difference**

One turn in a ten-claim Claude API conversation took 21.4 seconds because its request had crossed a 50K-token threshold and had to summarize the history before replying. When the summary came from a separate request sent in the background, the slowest turn took 4.9 seconds, close to the 5.4 seconds measured when nothing was compacted. These figures compared threshold compaction with background compaction, both in beta, in the Claude Cookbook's latency optimization demo of November 2, 2026. Results can differ between runs as service conditions shift.